**`client.Beta.MemoryStores.Memories` in Go and C#**

`client.Beta.MemoryStores.Memories` is the shared path to memory calls for Claude Managed Agents memory stores (beta) in the Go and C# SDKs, but two method names differ. Go creates with `New()` and fetches with `Get()`, while C# has `Create()` and `Retrieve()`. `Update()` is the same in both, and both spell the fields `Path` and `Content` with capitals.

```text
Go: client.Beta.MemoryStores.Memories.New()
Go: client.Beta.MemoryStores.Memories.Get()
C#: client.Beta.MemoryStores.Memories.Create()
C#: client.Beta.MemoryStores.Memories.Retrieve()
```